`agent_toolset_20260401` is the type value for the agent toolset in the Field monitor quickstart for Claude Managed Agents. It is the first item under `tools` in the `agent.md` frontmatter, and the entry consists of the `type` key alone, with no further settings:

```yaml
tools:
  - type: agent_toolset_20260401
  - type: mcp_toolset
    mcp_server_name: notion
```

The item after it is the MCP toolset for the agent's Notion server.